Intuit QuickBooks in Claude leaves the user in control of when Claude asks before making changes in QuickBooks. This is set per tool in the connector settings, and changes are logged. After reviewing a change that Claude proposes, the user selects "Allow once," "Always allow," or "Decline." In Cowork the options are "Allow for this task," "Allow for all tasks," or "Deny." Selecting "Always allow" lets Claude make changes without asking each time. The plugin is available in the United States.